A freight-tracking company runs its shipment summarizer on Claude Platform on AWS against the `us-west-2` endpoint. An engineer plans to call a second region's endpoint with the same workspace ID, and he keeps a spreadsheet to estimate spend per region.

The first plan won't work, and the spreadsheet is unnecessary. A workspace, the unit that inference and resource requests target, belongs to exactly one AWS region: that of the endpoint called to create it. One created in `us-west-2` is reachable only through the `us-west-2` endpoint. For another region, he creates a new workspace by calling that region's endpoint.

Because usage, quotas, cost, files, batches, and Skills all roll up by workspace, the Claude Console then gives him breakdowns per region. The binding doesn't pin where model inference runs; the `inference_geo` request parameter or a workspace default controls that.